**Data sources only read, so they can skip the admin alias in my Anthropic Terraform config, right?**

They can't. Once a configuration on the Claude API has a second `provider "anthropic"` block with `alias = "admin"`, which holds the organization-level profile, every organization data source needs `provider = anthropic.admin`, exactly as every organization resource does:

```hcl
resource "anthropic_service_account" "ci" {
  provider = anthropic.admin
  # other arguments: see this resource's Terraform Registry page
}
```

Put the same line inside each organization `data` block. Organization types include `anthropic_workspace`, `anthropic_workspace_member` and `anthropic_federation_rule`. Managed Agents resources such as `anthropic_beta_agent` stay with the unaliased block, whose credential acts in one workspace. This two-block layout is for a workspace that already exists, and the provider is in beta.